**Who does what in a Claude-powered artifact app: Claude, creator, and user compared**

Anthropic's July 25, 2025 article on Claude-powered apps (artifacts built in the Claude app that call Claude through an API) divides the work among three parties.

| Party | Role |
|---|---|
| Claude | Writes the code and, according to Anthropic, handles technical details such as prompt engineering, error handling, and orchestration logic |
| Creator | Focuses on the idea, and can see, modify, and freely share the code |
| App user | Authenticates with an existing Claude account |

**Claude's share** is the engineering. Its output is real code that orchestrates complex AI functionality, and that code stays open to the person who asked for it.

**The creator's share** is direction. A creator can use a Claude API inside the artifact, process files, and create rich user interfaces with React. Because the code is visible and editable, the creator can also change it directly.

**The user's share** begins with signing in, since the user's current Claude account serves as authentication. Anthropic also lists the ability to see, fork, and customize any artifact, where forking means making a copy to develop separately.

One job is absent from every row of the table. Anthropic states that no one needs to manage API keys, which applies to the creator and the user alike.